**Getting a blocked call checked again**

To have Claude Code's auto mode classifier look at a denied tool call a second time, tell Claude to try it again. This is the follow-up step once you have supplied the missing context in settings, whether you marked a destination such as a package registry as trusted through `autoMode.environment` or described a routine action such as a staging deploy in `autoMode.allow`.